The Steering Auth group of the Model Context Protocol (MCP) was split in the migration path suggested by SEP-1302 (created 2025-08-05). It was to become an Interest Group, for discussion, plus several Working Groups, for deliverables: client-registration, improve-devx, profiles and tool-scopes. The same path made Transports an Interest Group and made Security an Interest Group as well, perhaps with a Security Best Practices Working Group.